**I've written plenty of Playwright. Am I right that the webapp-testing skill always wants the browser headless? Any other ground rules for launching and shutting down?**

You're right: the webapp-testing skill in Anthropic's anthropics/skills repository tells Claude to always launch Chromium in headless mode, meaning without a visible browser window. Two related rules come from its best practices. Synchronous scripts use `sync_playwright()`, and the browser is always closed when the work is done. Trimmed from the skill's example, the three rules look like this:

```python
from playwright.sync_api import sync_playwright

with sync_playwright() as p:
    browser = p.chromium.launch(headless=True)
    # ... your automation logic
    browser.close()
```